`diagnostics.previous_message_id` is the Messages request parameter for cache diagnostics, which launched in beta on May 13, 2026. When a request passed it, the Claude API reported a `cache_miss_reason`. That value explained where the prompt cache prefix diverged from the previous turn. Requests had to include the `cache-diagnosis-2026-04-07` beta header.